# Worksheet: re-estimating a floor-plan description service on Claude Haiku 5.5

The service sends a property's floor plan image and a text brief to the Messages API, and receives a written description. Fill in each line again after moving from Claude Haiku 4.5.

**Line 1: text tokens.** Claude Haiku 5.5 tokenizes as Claude 4.7 and later models do, producing approximately 30 percent more tokens than Claude Haiku 4.5 for the same input. Use that only as a rough guide, since content determines the exact rise. For the real number, count the brief with `model` set to `claude-haiku-5-5`. Figures from older `usage` logs are too low.

**Line 2: image tokens.** The thresholds above which an image is downscaled differ:

| Model | Tier | Long edge | Visual tokens |
| --- | --- | --- | --- |
| Claude Haiku 5.5 | High-resolution | 2,576 pixels | 4,784 |
| Claude Haiku 4.5 and earlier Haiku models | Standard | 1,568 pixels | 1,568 |

A plan scanned at 2,000 by 1,500 pixels consumes about 2.5 times as many visual tokens on the newer model.

**Line 3: output limit.** Each token now covers less text, so a `max_tokens` value fitted to Claude Haiku 4.5 might clip a description of the usual length.

**Line 4: price.** Apply Claude Haiku 5.5's prices to the new counts. Its prices are higher for long prompts, so check whether any requests fall into that category.

**No line for parsing changes.** The tokenizer doesn't alter the shape of requests, responses or streaming events.